**Does the token counter have its own rules for PDFs, separate from the Messages API?**

*I've shipped PDF features with Claude for a while and expect everything to carry over.*

Most of it carries over, with one exception. Claude's token counting endpoint accepts PDFs under the same PDF requirements as the Messages API, so there is no second set of document rules to learn. The difference is how the document is supplied. Counting works only with base64-encoded PDFs, meaning a `document` block whose `source` has `"type": "base64"`. A `document` block with a `url` or `file` source is unsupported here, and the endpoint returns an `invalid_request_error`, even though the Messages API accepts that block. If your production requests use those sources, encode the PDF as base64 for the counting call.